**Why do my proxy logs show CONNECT to IP addresses for Anthropic traffic from the Claude apps gateway? I expected hostnames.**

That's the default when `HTTPS_PROXY` is set. For `provider: anthropic` upstreams, the Workload Identity Federation token exchange, and `telemetry.forward_to` exports, the gateway resolves the hostname and checks it locally, then sends `CONNECT` to the checked IP address through the proxy. One exception applies: a telemetry collector listed in `NO_PROXY` is reached directly.

For hostnames, turn on proxy-only egress (v2.1.277 or later) with `CLAUDE_GATEWAY_PROXY_IS_EGRESS_BOUNDARY=1`, and the gateway hands these hostnames to the proxy instead. That mode needs `NO_PROXY` and `no_proxy` empty and `CLAUDE_GATEWAY_ALLOW_LOOPBACK` not turned on. Use it only when the proxy's allowlist is at least as strict as the gateway's own check.